Code review on a hotel concierge bot turned up a `parts = []` list, a string buffer for tool arguments and a dictionary of token totals. All three were filled inside an event loop over `client.messages.stream()`. The reviewer asked whether any of it was needed.

None of it was. In the Claude API's Python SDK, the `messages.stream()` helper assembles the text, the tool inputs and the usage figures, and `get_final_message()` hands back the assembled message. Collecting them from events by hand duplicates that work and should be avoided.

```python
with client.messages.stream(
    model="claude-opus-5-6",
    max_tokens=64000,
    tools=tools,
    messages=messages,
) as stream:
    response = stream.get_final_message()

tool_uses = [b for b in response.content if b.type == "tool_use"]
print(response.usage.output_tokens)
```

Here `tools` and `messages` are the bot's tool definitions and conversation. The lower-level `messages.create(stream=True)` is different: it accumulates no final message.